Picture a TypeScript helper that builds request parameters for Claude Fable 5.2 and is shared between live calls and batch jobs. The live path, through `client.beta.messages.create`, may ask the Claude API to rescue a policy decline on `claude-opus-4-8` within the same call. The batch path may not, so the helper has to drop that option there. The option in question is the beta `fallbacks` parameter, which the Claude Batches API rejects, leaving batched requests without server-side refusal fallbacks.